**Folders moved out by a Claude for M365 swap undo**

The moved folders left by undoing a store swap on Windows hold a copy of the earlier Claude for M365 store and the only copy of what the user created during the swap. That covers chats, skills, connector tokens and Claude's memory notes, and in Outlook the learned writing style, draft preferences and scratchpad. A downloaded transcript doesn't back up the memory notes or those Outlook items. Treat the folders as a secret. Signing out deletes nothing inside them, and they should be deleted only once the user confirms that nothing in them is needed.